Fixing a label or nudging a card in a prototype does not require asking Claude. To rewrite text, double-click it; to reposition something, drag it; to pick an element, click it once, and its settings then appear in Properties. New text, notes, shapes or an extra artboard (the frame that holds one screen) come from the toolbar. These are the manual editing controls on the Claude Design canvas.